**I don't want to ban a whole mod, only stop it from writing files. Possible in Claude Code?**

Yes. A policy mod, meaning a mod your organization runs to watch or refuse what other mods do, can handle most mods API calls by name. Hooking the `fs.write` event, for instance, gives you other mods' `$.fs.write` calls, which you can record or refuse. To block the call while the mod stays loaded, check who made it and then return `{ deny: 'your reason' }`. This JavaScript hook denies writes from a mod named `reader`:

```javascript
export function register(on) {
  on('fs.write', async ($, e, next) => {
    if (next.origin.plugin === 'reader') return { deny: 'your reason' }
    return next(e)
  })
}
```

Calls from everyone else continue unchanged through `next(e)`.